A bootcamp graduate set up automatic formatting in Claude Code, asked Claude for an edit, and saw no message about it. She suspects the setup is broken.

Silence is the normal result. Her configuration is a `PostToolUse` hook, a shell command that Claude Code runs after the `Edit` or `Write` tool, in the project's `.claude/settings.json`:

```json
{
  "hooks": {
    "PostToolUse": [
      {
        "matcher": "Edit|Write",
        "hooks": [{ "type": "command", "command": "f=$(jq -r '.tool_input.file_path') && npx prettier --write --ignore-unknown \"$f\"" }]
      }
    ]
  }
}
```

When this Prettier hook succeeds, Claude Code shows nothing in the conversation. The evidence is in the edited file, which should be reformatted. For a quick test, she asks Claude to add a line with single-quoted strings to a JavaScript file and then opens that file. With Prettier's default settings, the hook rewrites those strings to double quotes. The command depends on `jq` being installed.